An operations coordinator at a landscaping firm is writing a short guide for colleagues who want to reach the company's customer records from their AI chat. She needs an exact inventory of the actions that the connection offers.

The firm's customer relationship management (CRM) data is in Nutshell, and the Nutshell CRM listing in the Claude marketplace names 11 tools for Claude:

```
fetch
get_entity_custom_fields
get_individual_entities
get_user
nutshell_events
nutshell_leads_report
nutshell_list_entity
nutshell_list_entity_field_info
nutshell_list_entity_from_saved_filter
nutshell_saved_filter
search
```

Six of the names begin with `nutshell_`, three begin with `get_`, and the remaining two are `fetch` and `search`. These 11 tools come with a listing whose stated purpose is to let Claude users search leads, contacts and companies, pull sales reports and review deal timelines in chat. The coordinator can copy the names into her guide exactly as written.